Months ago, Priya, a database developer, pasted a password into a chat while debugging, and she put an API key in the arguments of a local MCP server. Now she is moving to a new Mac and has saved her Claude data in a team folder so she can fetch it later.

The file she made is the export zip file from Claude Desktop connected to Claude for Government, and it isn't encrypted. Anyone who has it can read it, including any passwords or keys written in her data, whether in a chat, in a file, or in a local MCP server's arguments. Everyone who can open that team folder could read both of her secrets. Priya should keep the zip file private, copy it to the new computer in a way her organization allows, and delete every copy once she no longer needs it.